**I run several agents, and right now I download every deployment and throw away the ones that belong to other agents. Can the Claude API do that filtering for me?**

Yes. The List Deployments endpoint, `GET /v1/deployments` in the Managed Agents beta, takes an optional string query parameter called `agent_id`. Give it the ID of one agent, and only that agent's deployments come back:

```bash
curl "https://api.anthropic.com/v1/deployments?agent_id=agent_011CZkYpogX7uDKUyvBTophP" \
    -H 'anthropic-version: 2026-10-21' \
    -H 'anthropic-beta: managed-agents-2026-04-01' \
    -H "Authorization: Bearer $ANTHROPIC_API_KEY"
```

Because `agent_id` is optional, leaving it off simply skips the agent filter. With it set, your client-side filtering step is no longer needed.